Not every `403` from the Claude Tag API traces back to the key or its scopes. Sometimes the cause is a change that the organization itself can't make, and the next step is a question to the Anthropic account team about what the organization is allowed to change. Look at `error.details.error_code` to recognize these cases: `claude_tag_writes_not_enabled` (read-only access), `compliance_configuration_restricted`, or `remote_sessions_not_enabled`. The Claude Tag API is in beta, and only Claude Enterprise organizations have it.